An IT engineer at a shipping company wrote an onboarding script that assigns Anthropic organization roles such as `developer` and `billing` to new staff. It was built for the company's Claude Console organization, and she now wants to point it at the Claude Enterprise (claude.ai) organization that the office staff use.

The role mapping needs rewriting first. The roles `user`, `claude_code_user`, `developer`, `billing` and `admin` are the set for Claude Console organizations. Claude Enterprise organizations have a different set of organization roles, and the API can assign only two of them there: `user` and `managed`. Her script's Enterprise branch should therefore send one of those two values. The credential also changes: Enterprise calls use a scoped key that the primary owner creates in claude.ai.